**File checkpointing tracks local files (Claude Agent SDK)**

File checkpointing in the Claude Agent SDK records file changes during an agent session so that `rewind_files()` (Python) or `rewindFiles()` (TypeScript) can return files to a checkpoint, which is a prompt that started a turn. Tracking is limited to local files. Remote files and network files aren't tracked, even when checkpointing is enabled with `enable_file_checkpointing=True` or `enableFileCheckpointing: true`.